The bookkeeper at a crossword app wants to know whether the company pays for all 12,000 clue-writing requests sent to Claude last week, given that several hundred produced nothing.

Those requests went through the Message Batches API, Claude Platform's way of processing many Messages requests asynchronously. After a Message Batch ends, every request in it holds exactly one of four result types:

- `succeeded`: the request worked, and the result includes the message.
- `errored`: an error occurred and no message was created.
- `canceled`: the user canceled the batch before this request reached the model.
- `expired`: the batch hit its 24-hour expiration before this request reached the model.

Anthropic doesn't bill requests that end as `errored`, `canceled` or `expired`. The developer can tell the bookkeeper that the empty requests in those three groups cost nothing, then sort the results by type to show the split.